**Deploying the Pitch Agent template**

Deployment of the Pitch Agent managed-agent template in Anthropic's anthropics/financial-services repository takes three environment variables and one script. Export `ANTHROPIC_API_KEY`, `CAPIQ_MCP_URL` and `DALOOPA_MCP_URL`, then run the deploy script from the template's directory, `managed-agent-cookbooks/pitch-agent`, passing the slug `pitch-agent`. Steering events, the messages that direct the deployed agent's work, are given in `steering-examples.json`.

```bash
export ANTHROPIC_API_KEY=sk-ant-...
export CAPIQ_MCP_URL=... DALOOPA_MCP_URL=...
../../scripts/deploy-managed-agent.sh pitch-agent
```